**Why did output consistency matter so much to tl;dv's product team when they worked with Claude?**

Consistency determined what the team could put in the interface. Anthropic's case study on tl;dv, the meeting intelligence platform, says the quality and consistency of Claude's output allowed the company to embed AI-generated insights in more sophisticated user interfaces, including graphs and dashboards. Aranzazu del Castillo Figueruelo, Designer and Researcher at tl;dv, explained that such interfaces require the AI to deliver consistent, well-formatted results. In del Castillo Figueruelo's words, "Anthropic is the only AI that satisfies our requirements."